# The Bash sandbox and its boundaries in Claude Code 2.1.309 and 2.1.310

Claude Code, Anthropic's agentic coding tool for the terminal, can run shell commands inside a sandbox. Two consecutive releases changed what happens at the edges of that sandbox.

The first case is a sandbox that never starts. On Linux, Ubuntu's AppArmor restriction on user namespaces can keep bubblewrap from starting the sandbox. Version 2.1.310 improved both the `/sandbox` command and the sandbox startup warning so that, when this restriction is the cause, they name it and explain how to lift it.

Version 2.1.309 had already addressed the state in which the sandbox is enabled but cannot run. In that state, commands that the settings exclude from the sandbox were changed to ask before they write to the sandbox's write-list paths, and the unsandboxed fallback is refused.

Git worktrees changed in the same 2.1.309 release. When Claude Code creates or reuses a worktree, git no longer fetches objects on demand. The change covers ordinary clones, and it covers partial clones that have a Bash sandbox configured. A partial clone of that kind fetches the objects first.

A related boundary is the set of working directories. Auto mode shows a prompt before the first read outside them, and 2.1.310 improved that prompt to say when blocking those reads makes shell commands ask for permission. That release also improved memory use in non-interactive sessions, meaning `-p` and the Agent SDK, during compaction when the transcript file is very large.